**`wag` credentials for several accounts on one server**

`wag` credentials (workload authorization grants, beta in Claude Managed Agents) support several accounts behind one MCP server URL. Create one credential per account, put each in a separate vault, and set `aud_tenant` to that account's identifier. A session uses one credential for each server URL, so reference only the vault for the account you want. The `auth` object in the first vault:

```json
{"type": "wag", "mcp_server_url": "https://mcp.example.com/mcp", "aud_tenant": "acme-prod"}
```

The `auth` object in the second vault:

```json
{"type": "wag", "mcp_server_url": "https://mcp.example.com/mcp", "aud_tenant": "acme-sandbox"}
```